`anthropic_beta_vault_credential` is a resource of the Anthropic Terraform provider, installed from the Terraform Registry with the source address `anthropics/anthropic`. It manages a credential stored in a vault. Sensitive fields of the credential are never returned in responses, so a secret that is supplied to the resource does not come back when the credential is read. The provider, which is in public beta, manages an Anthropic organization and its Claude Managed Agents resources as code.

```terraform
resource "anthropic_beta_vault_credential" "example_beta_vault_credential" {
  vault_id = anthropic_beta_vault.example_beta_vault.id
  auth = {
    static_bearer = {
      token_wo         = "bearer_exampletoken"
      token_wo_version = 1
      mcp_server_url   = "https://example-server.modelcontextprotocol.io/sse"
    }
  }
}
```